**I figured service tiers apply to whatever Claude model I call. True?**

Not quite: the Claude API supports service tiers only on select models. The supported model IDs are:

- `claude-fable-5` (Claude Fable 5)
- `claude-opus-4-8` (Claude Opus 4.8)
- `claude-opus-4-7` (Claude Opus 4.7)
- `claude-opus-4-6` (Claude Opus 4.6)
- `claude-opus-4-5-20251101` (Claude Opus 4.5)
- `claude-sonnet-4-6` (Claude Sonnet 4.6)
- `claude-haiku-4-5-20251001` (Claude Haiku 4.5)

Support is through the Messages API; service tiers are not available for Managed Agents. A listed model isn't enough for priority handling, either. Priority Tier needs an existing capacity commitment, which covers a specific model version and is no longer sold, and service tiers are a legacy feature.